Neither your bill nor your customer's bill shows a charge for a batch request that the Claude API refused because it was marked as customer-paid. The request ends as `errored` with an `invalid_request_error`, and nobody is billed for it. To get the work done in a batch, send it as paid by you, and then your organization is charged as usual. This is how Message Batches treat Linked billing, the beta Claude Platform OAuth feature for charging a linked customer's Claude organization.